**Which headers a Workspace lookup can carry in the Claude API**

When fetching a single Workspace from the Claude API, a request may send a version string, and it may send a list of `AnthropicBeta` values; neither is required. A string such as `2026-10-21` goes in the header named `anthropic-version`. The array of `AnthropicBeta` values goes in the header named `anthropic-beta`. These two optional headers apply to the beta Get Workspace endpoint, whose route is `GET /v1/organizations/workspaces/{workspace_id}`.